# Why new group settings in Claude Code may not reach members at once

The Claude Code Managed Settings API, a beta for Claude Enterprise organizations, lets an administrator create or replace one RBAC Group's managed settings with `POST /v1/organizations/claude_code/managed_settings/rbac_groups/{rbac_group_id}`. Storing a settings document for a group and changing what a member receives are separate matters. Two things stand between them: the organization's mode and the group order.

**The mode.** While an organization is in `organization` mode, a write to a group's settings is accepted but alters nothing for any member. The group's settings begin to apply only when the organization switches to `rbac_groups` mode.

**The order.** `rbac_group_order` is the ordered list of groups that have settings, and it matters for people who belong to more than one of them. A group that receives settings for the first time is placed at the end of the list. A group whose settings are merely replaced stays in the position it held. Suppose a developer belongs to a group named Backend, which is already in the order, and also to a group named Platform, which has just received its first settings. Platform lands last, so the developer keeps Backend's settings until Platform is moved up.

**The ceiling.** The order holds a limited number of groups. When it already contains the most groups allowed, the endpoint responds with HTTP 400 and puts `rbac_group_order_limit_exceeded` in `error.details.error_code`. The remedy is to delete another group's settings and then send the write again.